`model`, `max_tokens`, `system` and `cache_control` are given to the SDK message thread helper once, at creation. After that, each `thread.send(...)` takes just the new message. The helper serves message threads (beta), which let the Claude Messages API hold a conversation briefly, and it drops `system` and `tools` from continue requests (every turn that extends an existing thread) by itself. This Python example needs `anthropic` 2.2.0 or later:

```python
thread = client.beta.messages.thread(
    model="claude-opus-5-6",
    max_tokens=16000,
    cache_control={"type": "ephemeral"},
    system="You are a support agent for Acme. Keep replies short.",
)
thread.send({"role": "user", "content": "Hi! I have a question about an order."})
thread.send({"role": "user", "content": "How long does standard shipping take?"})
```